**`group.speed` in the Claude API token usage report**

`group.speed` gives the inference speed mode of a row's usage in responses from Get Token Usage By Dimension (`GET /v1/organizations/analytics/usage`). It takes one of two values, `fast` or `standard`, and stays null unless the request lists `speed` in `group_by[]`. The endpoint belongs to the Claude API, is in beta, and is not available to organizations with HIPAA readiness enabled.

```bash
curl -G https://api.anthropic.com/v1/organizations/analytics/usage \
    -H 'anthropic-version: 2026-10-21' \
    -H 'anthropic-beta: analytics-usage-cost-2026-08-24' \
    -H "Authorization: Bearer $ANTHROPIC_API_KEY" \
    -d 'starting_at=2026-09-01T00:00:00Z' \
    -d 'group_by[]=speed'
```